A developer at a regional bookstore chain is planning a Claude connector with two kinds of tools. One searches the shelves and is useful to anybody. The other shows what a customer has bought, which makes sense only for a known person. He is sketching two separate servers and a custom "login needed" message.

One MCP server with lazy authentication fits this case. The feature is meant for servers where some tools work without the user's identity, in the way a product catalog can be browsed anonymously while an order history can't. Claude calls the search tool straight away and asks for OAuth sign-in only when it reaches the purchase tool. No custom message format is needed either: the challenge that the server sends to trigger Claude's sign-in prompt follows the MCP authorization specification, as an HTTP `401` with a `WWW-Authenticate` header.